Enterprise Data Controls and Enterprise Frontier Safeguards (EFS) are both switched off at the account level when a company sets up an AWS account as an EFS platform on Amazon Bedrock, meaning it offers EFS to the customers it serves Claude to. That change could also end the account's zero data retention. For this reason, two kinds of account should not be used: one with zero data retention, and one where EFS already covers the company's own traffic.